Which models can have a growing conversation condensed automatically when Claude runs on the Azure-hosted Microsoft Foundry option? Only seven: Claude Haiku 5.5, Claude Sonnet 5, Claude Sonnet 5.5, Claude Sonnet 5.6, Claude Opus 4.8, Claude Opus 5 and Claude Opus 5.5. A tool-heavy task built on any of them can opt in through the Messages API. The feature that does the condensing is threshold compaction, listed as beta for Microsoft Foundry (hosted on Azure).